**Why a plain name or GUID fails as an AD FS audience**

An AD FS relying-party trust identified only by a plain name or a GUID will not match what Claude Desktop on 3P sends, because a value lacking a scheme goes out as `https://<value>`. The fix is on the trust: give it an additional identifier of the form `https://…` or `urn:…`. Then enter that identifier as `resource` in `inferenceGatewayOidc`, the attribute that names the gateway or proxy's audience in access-token mode. Users sign in again after the edit. The parent key is deprecated, but no end date is set.

```json
"resource": "https://<relying-party-identifier>"
```